**Reference: The Thirteen Tools of the Hevy Plugin for Claude**

The Hevy plugin connects Claude to Hevy, a mobile app for tracking gym workouts. Its Claude marketplace listing names thirteen tools, and they can be sorted by the verb at the start of each name.

| Leading verb | Count | Tool names |
|---|---|---|
| get | 4 | `get_user_preferences`, `get_user_workouts`, `get_user_routines`, `get_hevy_routine_folders` |
| search | 1 | `search_hevy_exercises` |
| create | 4 | `create_hevy_plan`, `create_hevy_routine`, `create_hevy_routine_folder`, `create_custom_exercise` |
| update | 1 | `update_hevy_routine` |
| render | 3 | `render_hevy_plan`, `render_hevy_routine`, `render_hevy_workouts` |

Sorting the same names by their subject gives a second view. Routines appear most often, in `get_user_routines`, `create_hevy_routine`, `update_hevy_routine` and `render_hevy_routine`. Routine folders have two tools, `get_hevy_routine_folders` and `create_hevy_routine_folder`. Plans also have two, `create_hevy_plan` and `render_hevy_plan`. Workouts are named in `get_user_workouts` and `render_hevy_workouts`, and exercises in `search_hevy_exercises` and `create_custom_exercise`. Preferences appear once, in `get_user_preferences`.

Several naming details help with getting the identifiers exact. Three of the four get tools use `user` in the name, while the fourth, `get_hevy_routine_folders`, uses `hevy`. Among the create tools, `create_custom_exercise` is the only one without `hevy` in it. The word for folders is plural in `get_hevy_routine_folders` and singular in `create_hevy_routine_folder`. All three render tools begin with `render_hevy_`, and `update_hevy_routine` is the single tool in the list whose name starts with update.